Agent Skills have no model restriction: every Claude model can use them. A Skill packages instructions, metadata and optional resources such as scripts or templates, and Claude applies it automatically when it is relevant. The conditions that do exist come from other places. The runtime environment differs among claude.ai, the Claude API and Claude Code, and a cloud platform can set hosting or endpoint limits, as Microsoft Foundry does by supporting Skills only on deployments hosted on Anthropic.